Users post comments, sellers create listings, advertisers submit creatives, and a company's own marketing team drafts campaigns that legal has to clear. This material comes in without pause, often faster than any human team could review it. Before release, each item is compared with a policy that a policy, legal or brand team wrote in plain English, and it is then published, rejected or passed to a human reviewer. Anthropic's cookbook "Content policy enforcement with Claude", in the claude-cookbooks repository, calls this process content moderation.